A wedding planner's app needs Claude to visit venue websites, read capacity details and fill in inquiry forms. The developer has been prototyping with a full virtual desktop, where Claude takes screenshots and moves the mouse, yet no step ever opens anything except a web page.

His prototype uses the computer use tool, which gives Claude screenshot, mouse and keyboard control of a desktop environment. For work that stays inside webpages, the browser use tool is the closer fit. It lets Claude navigate, read and interact with pages in a browser environment that the developer provides himself. The deciding question is whether the task leaves the browser. Venue research and form filling do not, so the browser use tool suits them. A step that operated a desktop seating-chart program would call for the computer use tool.